Carlos, an electrician, gets a curt and slightly insulting email from a warehouse manager. It asks about three things: a light switch, an outlet and a full panel upgrade. The work is squarely what Carlos does, but his assistant wants to bin it for the attitude.

Two sorting rules in the speed-to-lead skill of Anthropic's Small Business plugin apply. The first is "Out of scope is about fit, not about tone." Out of scope is the bucket for the wrong service, the wrong area, jobs too small, or work the owner does not do. A rude inquiry that fits is still qualified, so Claude is told to route it and let the owner decide. The second is "One inquiry, one bucket." When someone asks about several things, the sort goes by the one with the highest value, which in this email is the panel upgrade. Carlos then chooses whether to take the customer.